**Keeping the advisor after January 2027**

A Claude Code user who still wants Claude to consult a second, stronger model after the deprecated advisor tool shuts off in January 2027 can opt back in. Three things are needed: Claude Code at v2.1.353 or later, an environment variable with the value `1`, and a restart of Claude Code once the value is in place. Anthropic recommends a single strong model chosen with `/model` instead, but for those who opt in, the variable is:

```
CLAUDE_CODE_ENABLE_DEPRECATED_ADVISOR=1
```